**New to threat modeling here. The Claude Cookbook vulnerability agent ends its threat model with a list of questions instead of answers. What's that list for?**

That list, titled "5. Open questions", records what reading code cannot settle. In the vulnerability detection agent recipe (April 22, 2026, Python Claude Agent SDK, `claude-opus-4-7`), the schema names three kinds of unknowns: the deployment context, which inputs an attacker controls in practice, and the blast radius, meaning how far the damage from a compromise reaches.

The list then becomes the agenda for an interview with the application owner. The agent first drafts the model from code alone (the bootstrap turn) and collects its unknowns there. The owner answers them, and in a second turn the agent uses those answers to refine the likelihood and impact of each threat.